Advisor tool overhead is the cost of carrying the tool's definition in a Claude API request: about 1,000 prompt tokens each time, charged whether or not the executor model ever asks for advice. The advisor tool is in beta. Prompt caching softens the charge in a multi-turn agent loop, where every request after the first pays the cache-read price for the definition. Short tasks done in a single request have no later turns to discount, so the overhead weighs most on them. Measure the consult rate on your own tasks.